A property management firm's PHP admin panel shows fewer plugins than the company has. The loop stops as soon as a response holds fewer rows than it asked for, on the assumption that a short batch marks the end.

That assumption fails for List plugins (`GET /v1/organizations/plugins`) in the Plugins API for Claude Enterprise organizations. The endpoint might return a page with fewer than `limit` rows, or with no rows, while the `next_page` cursor is still set. Only a `next_page` of `null` ends the list.

List iterators in every SDK except PHP allow for this and request the next page while `next_page` is set. The CLI does too, except with `--format raw`. In PHP and cURL, the developer requests each page himself. His loop should ignore the row count, pass each response's `next_page` as the `page` parameter, and stop when it is `null`.